# Five mistaken assumptions about Claude Academy enrollment data

Dashboards built on the Admin API endpoint `GET /v1/organizations/academy/enrollments` can go wrong in the ways below. The endpoint lists enrollments, each of which is a member's record for one Claude Academy course.

**"The data shows quiz results."** Scores, quiz attempts, time spent and lesson-by-lesson progress are all absent from enrollments.

**"A stale `updated_at` marks an idle learner."** A member can work through lessons while `updated_at` stays the same, because lessons move it only if the status changes. The field holds the latest of when Claude Academy recorded the enrollment, the last status or badge change, and a move to your organization.

**"Anything other than `enrolled`, `in_progress` or `withdrawn` is finished."** Anthropic can add values to `status.type`. Only `completed`, which is final, means that the member finished, and code should treat an unrecognized value as not completed.

**"Every course an employee takes is listed."** The list covers current members only, and only enrollments that count toward your organization. The earlier of two events decides where one counts. Enrolling on Claude Academy assigns it to the organization or personal account the member was signed in to then. Bringing it over from Skilljar, the former course site, assigns it to the organization or personal account in use when the member first brought courses over. If any of those courses counts toward your organization, later Skilljar arrivals can too.

**"`updated_at[gt]` is an exact cutoff."** Both `updated_at[gt]` and `updated_at[gte]` can include enrollments that last changed slightly earlier than the given time. These two, along with `updated_at[lt]` and `updated_at[lte]`, require `order_by=updated_at` and a time that has a time zone.